The model-update skill in Anthropic's anthropics/financial-services repository opens with a step called Identify What Changed, which determines what triggered the update to a financial model. It offers five types:

- **Earnings release**: new quarterly actuals to plug in.
- **Guidance change**: the company updated its forward outlook.
- **Estimate revision**: the analyst is changing assumptions based on new data.
- **Macro update**: interest rates, FX (foreign exchange) or commodity prices changed.
- **Event-driven**: M&A, restructuring, a new product or a management change.